Lucas, a build engineer, wrote a helper script that decides which diagnostics to gather and prints a line such as `` !`node --version` ``. His Claude Code skill calls that script through a placeholder, and he expected the printed line to run next. Instead, Claude received the line as literal characters and no version number.

The feature he is using is dynamic context injection, in which `` !`<command>` `` in a skill's `SKILL.md` is replaced by the command's output before Claude reads it. Claude Code makes that substitution a single time, over the original file. Whatever a command prints is inserted as plain text and isn't scanned again, so one command can't generate a placeholder for a later pass.

Lucas has two fixes. He can write each placeholder directly in the skill file, or have his script run the diagnostics itself and print their final results.